# Glossary: five Claude API terms for long-running conversations

**Cache diagnostics.** This feature finds out why a request missed the prompt cache. It is the companion of prompt caching, which a request uses through `cache_control`. Caching is described at `https://platform.claude.com/docs/en/build-with-claude/prompt-caching.md`. Diagnostics, including any beta header it needs, is described at `https://platform.claude.com/docs/en/build-with-claude/cache-diagnostics.md`.

**Fast mode.** The definition of this speed option depends on two separate measures: output tokens per second and time to first token. The page `https://platform.claude.com/docs/en/build-with-claude/fast-mode.md` keeps the two apart when it explains what gets faster. It also gives the pricing and the tokens that pricing applies to, the interaction with caching, and a fallback pattern.

**Prefix check.** Under preserved thinking, edits to earlier turns of a conversation can be checked. What a failed check does is described model by model. The list of checked edits, the affected models and the handling of both outcomes are at `https://platform.claude.com/docs/en/build-with-claude/preserved-thinking/prefix-checks.md`.

**Task budget.** This is a limit that the model sees and paces its work to. It needs a beta header and a supported model. For what the budget counts and what happens when it runs out, read `https://platform.claude.com/docs/en/build-with-claude/task-budgets.md`.

**Turn-scoped system message.** Turn-scoped messages have a beta header of their own. They share a page with mid-conversation system messages, which are system messages appended after a conversation has begun: `https://platform.claude.com/docs/en/build-with-claude/mid-conversation-system-messages.md`. That page also explains the effect on the prompt cache.